**Is it true I can either just type `/standup` or tell Claude about my day in a sentence? I'm using the Engineering plugin from Anthropic's knowledge-work-plugins repo.**

Yes, the skill accepts both. The first route depends on your tools being connected: in that case you type `/standup` and Claude gathers everything automatically. The second route is to describe what you did, covering things like work done, pull requests reviewed and whatever is blocking you. The skill's own example of such a description is:

"Worked on the auth migration, reviewed 3 PRs, got blocked on the API rate limiting issue."

Claude then structures that sentence into a standup update. The skill labels the two routes "Option A: Let me pull it" and "Option B: Tell me what you did".